# How to manage one RBAC Group's Claude Code managed settings

These steps use the Claude API's beta organization endpoints. An RBAC Group is a group that organization members can belong to, and `{rbac_group_id}` in a path stands for the identifier of the group in question.

**1. See which groups have settings.** List RBAC Group Claude Code Managed Settings shows the RBAC Groups that have Claude Code managed settings, starting from the highest precedence.

```
GET /v1/organizations/claude_code/managed_settings/rbac_groups
```

**2. Read one group.** Adding the group's identifier to the path calls Get RBAC Group Claude Code Managed Settings, which retrieves that group's settings.

```
GET /v1/organizations/claude_code/managed_settings/rbac_groups/{rbac_group_id}
```

**3. Write the group's settings.** Set RBAC Group Claude Code Managed Settings handles both creation and replacement, so the same `POST` serves a group that is getting settings for the first time and a group whose settings are being replaced.

```
POST /v1/organizations/claude_code/managed_settings/rbac_groups/{rbac_group_id}
```

**4. Remove the settings when the group should no longer have them.** Delete RBAC Group Claude Code Managed Settings has two effects. It deletes the group's Claude Code managed settings, and it takes the group out of `rbac_group_order`, the organization's RBAC Group order.

```
DELETE /v1/organizations/claude_code/managed_settings/rbac_groups/{rbac_group_id}
```

Steps 2 to 4 share one path and differ only in method: `GET` reads, `POST` creates or replaces, and `DELETE` removes.